A data team at a streaming service changes its Slack assistant's guidance to ask for results as tables. The update succeeds. A teammate goes back to work that was already under way with Claude, sees the old style, and files a bug saying the change was lost.

The change can be stored correctly and still not show there. With the Claude Tag API (beta, Claude Enterprise organizations only), the guidance is a Bundle's `instructions`, edited through Update Bundle. Running Claude Tag sessions keep the instructions that they started with, so an update doesn't alter a session in progress.

To check the new wording, the developer should test in a session that starts after the update. To confirm what was saved, she can read the Bundle object, which holds the Bundle's name, description and instructions.